**Q: I came across something called "stub" while browsing Claude plugins. What is it?**

stub is an accounting plugin listed in the Claude marketplace on claude.com, at claude.com/marketplace/plugins/stub. Its listing sums it up in one line: "Super simple AI native accounting." That wording is the listing's own description of the product. The page carries an "Add to Claude" link and a list of the plugin's tools, the named operations that it exposes. Their names refer to bookkeeping objects such as accounts, bank accounts, journal entries, income, expenses, clients and suppliers. Examples include `create_bank_account`, `add_journal_line` and `delete_supplier`.